`includeContext` is a parameter of the Model Context Protocol's `sampling/createMessage`. SEP-2596 (created 2026-04-17) classified its values `"thisServer"` and `"allServers"` as Deprecated. The migration path is to omit the field or use `"none"`:

```
includeContext: "none"
```

The two values have no independent removal clock. They follow the deprecation schedule of MCP's Sampling feature, which SEP-2577 deprecates as a whole, and they are removed no later than Sampling itself.